**Q: I'm in meetings most of the day. If Claude Duet needs my OK on something and I don't answer, does the whole job stall, or does it go ahead without me?**

Neither happens. Claude Duet, a research preview, is designed to show you what it plans to do and wait for your approval before four kinds of action: sending a message, making a payment, signing a document, or deleting anything. When you aren't free to respond, it completes the remaining parts of the task and raises the approval with you again later. The step that needs your sign-off is designed to wait while the rest of the work moves forward.